# Briefing: Jurisdiction Rules in docket-watcher

**Subject.** This briefing covers how the `docket-watcher` Managed Agent template in Anthropic's anthropics/claude-for-legal repository applies court rules to new filings, and what a deploying team must supply.

**Who applies the rules.** The `deadline-mapper` applies rules that the deploying team has configured, and it has no MCP and no web access. Its tier, `deadline-mapper` / Orchestrator, receives structured JSON and not filings. The tier is listed with `Read`, `Grep`, `Glob` and `Agent` tools and a read-only gdrive connector for jurisdiction config.

**What the team supplies.** The README asks for a local-rule table for every court in the portfolio. Federal rules need encoding only once, but "state trial courts and individual judges are where the landmines live."

**What happens when a court is missing.** A silent default is never allowed. The mapper must produce `confidence: low` together with `needs_verification: true`. A confident deadline on an obscure court is a reason to regard the rule table as stale until proven otherwise.

**How uncertainty is shown.** All deadlines include the `confidence` and `needs_verification` fields. Low-confidence entries are segregated in the report, and any deadline not derived from an unambiguous federal rule receives a verification callout.

**Why review goes further.** The README describes those markers as the minimum of human review and not its ceiling. Rules vary by jurisdiction, court, judge and local rule, and standing orders or case-specific case management orders can modify them. Judges override defaults by individual order, local rules change, and the docket's displayed date may not match the date the clerk actually docketed service.